Helix GenoSphere is a plugin listed in the Claude marketplace. It brings the Helix GenoSphere™ dataset directly into Claude, so that users can query human genomics and longitudinal clinical data, meaning clinical records that follow participants over time. The listing's one-line summary reads "Query human genomics & longitudinal clinical data". The listing describes the underlying dataset as a growing research clinico-genomic collection, one that links genomic data with clinical data.